The Virtual Agent Knowledge Base Sync Pipeline, from the partner-built Zoom plugin for Claude in anthropics/knowledge-work-plugins, opens its typical flow with a decision about sync mode. One side of the choice is sitemap, link-discovery or manual URLs, and the other side is a custom API connector. Step two is to configure an S2S (server-to-server) OAuth app along with the required scopes.